Ramp exposes business and treasury account balances with history, according to the cash-flow-snapshot skill in Anthropic's small-business plugin. For an owner who banks on Ramp, this answers the opening-balance question with a sourced figure, which the skill calls the difference between a payroll answer and a payroll guess. One caution accompanies the data: reimbursements pulled from Ramp may also live in the owner's expense tool, Expensify, and they are to be counted once.